The owner of a small candle shop wants several short promotional videos and wonders what she gives up by choosing the less expensive of two generators. According to the QuickDesign skill for the @quickdesign/cli tool, Kling 3 Pro costs less than Seedance 2.0 R2V (Seedance's reference-to-video mode) at most durations, though not necessarily at every one. The saving comes with three gaps. Kling 3 Pro has no reference grammar, meaning no tags like `@Image1` for pointing at reference images in a prompt. It has no audio-continuity primitive for carrying a voice between segments. And it has no native voice generation that matches Seedance's quality. If her videos are silent shots of flickering candles, those gaps may not matter. She can confirm the price for her chosen length first:

```bash
quickdesign cost kling-3-pro -d 5
```